**Why a commit you typed yourself got no security review**

A `git commit` or `git push` that you run in your own shell triggers no review, and neither does one issued through the `!` shell escape in a Claude Code session. Only commits and pushes that Claude makes with its Bash tool start the deeper, agentic background check, up to 20 in a rolling hour. That check is the commit and push review of the security-guidance plugin. If Python is older than 3.10 or the plugin's Claude Agent SDK install failed, it becomes single-shot on first-party authentication and is skipped on third-party providers like Google Cloud's Agent Platform.